**Continue later** is the control that lets a tenant administrator leave the Claude for Government tenant setup wizard, and it can be used at any point in the flow. The wizard has no separate configuration of its own: each of its steps edits the same settings as the matching page in the full admin portal. The Routing step and the portal's matching page, for example, act on the same routing rules.